**How do I stop a Google identity token that was minted for some other service from being exchanged for Claude API access?**

Pin `audience` in the `match` block of your Anthropic federation rule, the Workload Identity Federation resource that filters incoming tokens. With it set, the rule rejects Google-signed tokens issued for other consumers. The value has to be exactly the audience your workload asks the metadata server for. If the workload sends this request:

```text
GET http://metadata.google.internal/computeMetadata/v1/instance/service-accounts/default/identity?audience=https://api.anthropic.com&format=full
Metadata-Flavor: Google
```

then the rule needs `"audience": "https://api.anthropic.com"`. To confirm the two agree, decode a token from inside the workload and check that its `aud` claim reads `https://api.anthropic.com`.